So that a second run does not repeat finished work, a Claude Code slash command can record its completion in a flag file once the operation ends:

```bash
echo "$(date)" > .claude/operation-completed.flag
```

On later runs the command finds that file, reports the stored timestamp and stops. A user who wants the operation performed again deletes the flag with `rm .claude/operation-completed.flag` and reruns the command. This is the idempotency pattern, meaning safe repeated execution, given for marketplace commands in the marketplace-considerations reference of the plugin-dev plugin's command-development skill.